"If the agent takes notes, where do they go, and can I manage them myself?" Tomás asks this while planning an assistant for a museum's exhibit team. He wants it to remember things between conversations, but he also wants to be able to wipe its notes before each demo.

Claude's memory tool, `memory_20250818`, suits him because of how it is built. It is a file-based system: the memories are files stored under the `/memories` directory. It is also implemented client-side, meaning that the implementation lives in Tomás's own application, which carries out the memory operations Claude requests. That gives him full control. The Claude Cookbook notebook for Claude Sonnet 4.6 does something similar to what he wants, clearing all memory files to get a clean slate for its demonstration.